**Decision Guide: Choosing Inputs, Skills and Timing for a Zoom AI Feature**

The AI Integration guide in the Zoom plugin, found in the partner-built folder of Anthropic's knowledge-work-plugins repository, supports three planning decisions.

**Which input does the feature need?** Begin from the desired output.

- Real-time text comes from transcription, whose input is the audio stream.
- Mood indicators come from sentiment analysis, which accepts audio or a transcript.
- A meeting summary comes from summarization, which reads a transcript.
- A task list comes from action item extraction, which also reads a transcript.
- Multi-language output comes from translation, which accepts audio or a transcript.

**Which plugin skill applies?** For real-time media access, use `rtms`, the primary skill. If the feature runs as a meeting bot, use `zoom-meeting-sdk` (Linux).

**When should transcript-based work run?** The two features that read only a transcript have different schedules. Action items carry a target latency of under 5 seconds, and the recommended method is to process the transcript paragraph by paragraph. Summarization is classed as post-meeting and should be processed after the meeting ends.

The sample code keeps these two jobs apart as well. One function gives the full transcript to OpenAI's `gpt-4` and asks for a summary that includes key discussion points, decisions made, action items with owners and follow-up needed. A second function uses this system prompt:

```javascript
content: 'Extract action items as JSON array: [{task, owner, deadline}]'
```

The first function returns the model's message content as it is, while the second parses the content as JSON.